**knowledge-synthesis skill: large result sets**

For 15 or more search results, the knowledge-synthesis skill in Anthropic's enterprise-search plugin (knowledge-work-plugins repository) tells Claude to provide a high-level synthesis with the option to drill down. Its template is:

```
[Overall answer based on most relevant results]

Summary:
- [Key finding 1] (supported by N sources)
- [Key finding 2] (supported by N sources)
- [Key finding 3] (supported by N sources)

Top sources:
- [Most authoritative/relevant source]
- [Second most relevant]
- [Third most relevant]

Found [total count] results across [source list].
Want me to dig deeper into any specific aspect?
```